Being able to open a project somewhere in a Claude Enterprise organization doesn't show that Anthropic's Business Associate Agreement (BAA) covers it. What decides coverage is the product the project lives in, and projects outside chat are left uncovered however accessible they are. Where the Primary Owner has enabled HIPAA compliance and accepted a version of the BAA after December 2, 2025, the kind that counts as an Eligible Service is projects in chat.